**Q: Before I spend the afternoon digging through my Zoom Video SDK integration on Linux, are there a few fast tests that tell me whether the basics work?**

There are three, listed as "Quick Probes" in the Video SDK Linux preflight runbook of the partner-built Zoom plugin in Anthropic's knowledge-work-plugins repository.

1. **Token and join.** Token issuance and the join flow should succeed once end-to-end.
2. **Media.** Audio and video publish-subscribe operations should complete with the expected callbacks.
3. **Leave and rejoin.** The cycle should work without leaked listener or stream state.

The probes are step 6 of the runbook, which is meant for use before deep debugging. The next step is a fast decision tree that maps an immediate join failure, stuck media state or inconsistent behavior after an update to likely causes.